**Effort sweep, baselines and prompt review for Claude Fable 5.2**

An effort sweep compares effort levels on your own evals, and a migration from Claude Opus 5 to Claude Fable 5.2 calls for running it again. Two more tasks go with it. Re-baseline cost and latency, replacing the numbers gathered on Claude Opus 5. Review the system prompts, skills and other instructions that were carried over, since they were designed for earlier models. Claude Fable 5.2 supports all five effort levels and defaults to `high`.